**Q: Our admin configured the built-in web search in Claude Desktop. Where do I control search now? I expected the Web search row to handle it.**

Use the built-in server's own row. In Claude Desktop on third-party (3P), the **Web search** row controls the tool that your inference provider or gateway runs. It appears where the provider or gateway runs Web Search and `disabledBuiltinTools` doesn't list it.

The built-in web search is a server whose search backend your admin chooses. Once it's configured, it has a row of its own under **Plugins > Your plugins > Show all** and under **Plugins** in the message box's **+** menu, and you control search from that row.